**Q: My MCP tool returns a list of links, and I'd like the agent to open them with `web_fetch` on self-hosted Claude Managed Agents. It won't. What am I missing?**

The origin of the URL matters. On self-hosted Claude Managed Agents, an agent can fetch a URL only when it came from one of four places: a user message, a custom tool result, a search result, or a page the agent fetched. An MCP tool result isn't on that list, and neither is a system prompt or a file. When a link shows up only in one of those three, send it in a user message, and it then qualifies for fetching.